MCP tunnels on Claude Platform (research preview) require outbound connectivity for three components:

| Component | Destination | Port / protocol | Used during |
| --- | --- | --- | --- |
| Setup component | `api.anthropic.com` | 443 TCP | Provisioning and token rotation |
| cloudflared (Cloudflare's tunnel connector) | Tunnel edge (`198.41.192.0/19`, `2606:4700:a0::/44`) | 7844 TCP and UDP | Runtime |
| Proxy (Anthropic's routing component) | Your upstream MCP servers | As configured | Runtime |